Fact-checking a long magazine feature takes Claude dozens of lookups, and the newsroom's tool keeps getting replies that stop partway and have to be nudged along. Nobody needs the checks before the next morning.

Those stops are `stop_reason: "pause_turn"`, returned by the server-side agentic loop, the cycle in which Claude's calls to server tools such as web search and web fetch are run on the server. Work that can wait suits the Message Batches API. Its batch worker runs the very same loop as the synchronous Messages API, with one difference: no connection is being held open. A batch request can therefore go through more iterations in a turn before it returns `pause_turn`.

More room is not unlimited room. A batch result can still come back with `pause_turn`, meaning the turn is incomplete, so the newsroom keeps its continuation code and submits the paused assistant content in a follow-up request.